**Q: Keep-alive pings always beat the 1-hour prompt cache on the Claude Fable models, don't they? Our users often take 45 minutes to reply.**

Not with gaps that long. Anthropic tested 45-minute pauses between turns on a 5-issue triage session, and the 1-hour cache was cheapest on both models.

On Claude Fable 5.1, a session cost $0.59 with the 1-hour cache, $0.71 with a 5-minute cache kept warm by keep-alive requests (`max_tokens: 0` on the unchanged prefix), and $1.68 with the plain 5-minute cache. On Claude Fable 5.2, the same three settings cost $0.53, $0.65, and $1.43.

The keep-alive means leave out sessions that lost keep-alive requests. For your reply pattern, these measurements favor the 1-hour duration.